**New to workspaces: can I stop one project from overusing our Claude API account, and are there catches?**

You can. A Claude API organization can set a spend limit and rate limits for each workspace, which protects its workspaces from overuse. Three restrictions apply. First, workspace limits can't raise the organization's limits, so they are a tool for lowering usage only. Second, the default workspace can't have a spend limit on Claude Models on Google Cloud (Anthropic managed) or on Claude Platform on AWS. Third, Claude Platform on AWS doesn't offer per-workspace rate limit configuration at all. Check which platform you run on before you design your setup around these controls.